Tomasz looks after software for a small property management firm with buildings in Lille. A colleague has asked to use Claude to look up French electricians and locksmiths, and Tomasz wants an exact inventory of what the add-on exposes before he writes it into the team's internal notes.

The add-on in question is pagesjaunes, a plugin in the Claude marketplace for finding local professionals in France. Its listing shows three tools, meaning named functions that the plugin makes available to Claude:

```
get_business_details_and_phone
search_businesses
search_businessesId_by_name
```

Two of the three names begin with `search_businesses` and one begins with `get_`. When copying them, Tomasz keeps the spelling exact: `search_businessesId_by_name` has a capital "I" in "Id", with no underscore between "businesses" and "Id", while the other two names are entirely lowercase. His note on pagesjaunes therefore has three tool entries.